Scribd, Inc. found that approximately 70% of the content users had uploaded to Scribd and Slideshare carried low-quality or missing metadata. Metadata is the information attached to a document, such as a title, description or category, and the shortfall was primarily in descriptions. Users had difficulty discovering relevant material as a result. Anthropic's case study says that metadata generated by Claude helped address that 70% of content.